# The Anatomy of a Design System in the design-system Skill

The design-system skill belongs to the Design plugin in Anthropic's knowledge-work-plugins repository on GitHub. Its job is to audit, document or extend a design system. It is intended for three situations: checking components for naming inconsistencies or hardcoded values, writing up a component's variants, states and accessibility notes, and designing a new pattern that fits the system already in place. All three rest on a model of what a design system contains, which the skill divides into three parts.

**Design tokens** are the atomic values that define the visual language. The skill lists six categories:

- Colors: brand, semantic and neutral
- Typography: scale, weights and line heights
- Spacing: scale and component padding
- Borders: radius and width
- Shadows: elevation levels
- Motion: durations and easings

**Components** are reusable UI elements. In the skill's definition, each one has five things defined. Its variants are forms such as primary, secondary and ghost. Its states are default, hover, active, disabled, loading and error, and its sizes are sm, md and lg. Behavior covers interactions and animations, while accessibility covers ARIA and keyboard use.

**Patterns** are common UI solutions built by combining components, and the skill names four kinds. Forms take in input groups, validation and submission. Navigation includes the sidebar, tabs and breadcrumbs. Data display means tables, cards and lists, and feedback means toasts, modals and inline messages.

Under this scheme a border radius or an easing is a token, a button with its variants and states is a component, and a form with validation and submission is a pattern.